Before his small agency tries an add-on written by a stranger, the owner asks a simple question: did anyone check it, or can anybody post anything to the list?

For plugins listed in the GitHub repository anthropics/claude-plugins-community, which holds community-contributed plugins for Claude Cowork and Claude Code, the README describes three steps. It says every listed plugin has been submitted via claude.ai, has passed automated security scanning, and has been approved for distribution. The list is synced nightly from Anthropic's internal review pipeline, and pull requests opened directly against the repo are closed automatically. The owner should also know that the repository is deprecated, so he should look for the plugin at claude.ai/plugins.